**Pairing session notes: Managed Agents across four languages**

A senior engineer and a new hire are adding Claude Platform's Managed Agents to a codebase with Ruby, TypeScript, Go and PHP services.

**New hire:** Do we have to call the agent endpoints over raw HTTP?

**Senior:** No. Anthropic's SDKs ship beta support for Managed Agents, and it covers `/v1/agents`, `/v1/sessions`, `/v1/environments` and related resources. Since it is beta, you will find it under a beta namespace on the client.

**New hire:** What do I type in the Ruby service?

**Senior:** The same names that TypeScript and Python use:

```
client.beta.agents
client.beta.sessions
```

The first is for agents and the second is for sessions.

**New hire:** I pasted the first line into the Go service. Is that right?

**Senior:** Go spells it with capitals:

```go
client.Beta.Agents
```

**New hire:** And the PHP service?

**Senior:** PHP keeps lowercase names but uses its own variable and arrow syntax:

```php
$client->beta->agents
```

**New hire:** If I need a method or field that none of us remembers, where do I look?

**Senior:** Search that language's SDK repository for `BetaManagedAgents`, `beta.agents`, `beta.sessions` or the equivalent namespace for the language.

**New hire:** Can I try a resource before I write any SDK code?

**Senior:** Use `ant`, Anthropic's command-line tool for Claude Platform. It turns every API resource into a subcommand, so you can reach agents, sessions and environments from a shell while the four integrations are still in progress.